**Timestamp format in an RBAC Role from the Claude API**

The string `2024-10-30T23:58:27.427722Z` consists of a date, the letter `T`, a time with six fractional digits and a trailing `Z`. Code that parses the example role returned by `GET /v1/organizations/rbac_roles/{rbac_role_id}` meets this form twice. The call is Get RBAC Role, which fetches one role-based access control (RBAC) Role from the Claude API for Claude Enterprise organizations only, and the two fields holding such strings are `created_at` and `updated_at`.